# How to add a large Claude Code marketplace without a clone timeout

Claude Code installs plugins from marketplaces, which are plugin catalogs that it can clone from git repositories. A clone gets 120 seconds by default, and the same limit covers the re-clone that updates a marketplace. Past the limit, the add or update fails with `Git clone timed out after 120s` and a hint to set `CLAUDE_CODE_PLUGIN_GIT_TIMEOUT_MS`. Three remedies exist, each for a different cause.

## 1. Large repository or slow connection: raise the limit

`CLAUDE_CODE_PLUGIN_GIT_TIMEOUT_MS` takes milliseconds, so `300000` allows five minutes.

Bash or Zsh:

```bash
export CLAUDE_CODE_PLUGIN_GIT_TIMEOUT_MS=300000
```

PowerShell:

```powershell
$env:CLAUDE_CODE_PLUGIN_GIT_TIMEOUT_MS = "300000"
```

Retry in the same shell where you set the variable.

## 2. Monorepo: check out less

When the marketplace is part of a monorepo, the `--sparse` option limits the checkout to the directories you name:

```shell
claude plugin marketplace add <source> --sparse <paths>
```

Replace `<source>` with the marketplace source and `<paths>` with the directories to check out.

## 3. Large git submodules: update Claude Code

Submodule handling depends on the version. Claude Code v2.1.295 and later fetches only the submodules that hold plugin files. Versions before v2.1.295 fetch every submodule in the repository, and that work alone can use up the 120 seconds. If the repository has large submodules and you run an older version, update Claude Code and run the add or update again.